**Do all of the IAM roles need access to the new encryption key?**

*I'm changing the KMS key on our Amazon S3 bucket for Enterprise Frontier Safeguards customer-owned storage. We made the roles ourselves. I assume I grant the key to each one and I'm done?*

All but one. The `media-erasure` role is the exception, and every other role has to be allowed to use the new key.

A plain grant also misses something. The `transcripts` and `review` roles have write conditions that name the key, so update those places as well. In Enterprise Frontier Safeguards (beta) on Claude Platform, this role work comes right after you delete the External Storage (the bucket's registration) and before you edit the new key's policy. The procedure applies to IAM roles created with your own tooling.